"We left that option alone, so we get the standard behavior," says a code comment in a ski-resort trip planner built on the Claude API with Claude Haiku 5.5. The developer wants to know what actually happens when the app rewrites an earlier message.

The comment assumes a single default, and there is none. Preserved thinking verifies that replayed `thinking` blocks match the `system` prompt, `tools` and messages they were produced under, and `prefix_mismatch_behavior` decides what a mismatch does. Its default differs by model and by surface. An unset field can mean the check is recorded but not applied, so quiet logs prove little. The planner should always send a value under the header: `"error"` to fail the request, or `"drop_block"` as a stopgap that loses the affected reasoning and keeps serving. `"error"` stays out of production while a measured cause is unfixed.